**Q: Can I silence only the scheduled task alerts in Claude Desktop on 3P and keep my other notifications?**

Yes, if you run Claude Desktop on third-party (3P) 20.10192.0 or later. Open **Settings**, find **Notifications**, and turn off the **Scheduled tasks** switch. It affects only the desktop notifications that tell you a scheduled run finished, failed, is waiting for you, or can't start.

In those same versions, the notification about a finished run can show a line in which Claude says what it found, which you may want to keep. With the switch off, you can still read the latest run's status on the **Scheduled** pages in the Claude and Code tabs and on each task's page.